**A three-skill chain and a one-skill route for Zoom requests**

A request can need several Zoom skills or only one. The chain `zoom-rest-api -> zoom-oauth -> zoom-webhooks` is the route given for the prompt "Create a meeting, configure webhooks, and handle OAuth token refresh". By contrast, `zoom-meeting-sdk-web-component-view` alone covers "Build a custom video UI for a Zoom meeting on web". Both cases come from the Zoom plugin's `zoom-general` skill in Anthropic's knowledge-work-plugins repository, which leaves the complete TypeScript code and handoff contract to the file `references/routing-implementation.md`.